Compiled files keep landing next to the originals in Jonas's MCP server for a bike-share service, and the compiler lets loose types through. He needs a sound compiler configuration for this project, which is on v1 of `@modelcontextprotocol/sdk`.

Anthropic's anthropics/skills repository supplies one in the mcp-builder skill's v1 Node/TypeScript MCP guide, intended only for projects already on v1. Its tsconfig.json targets ES2022, uses Node16 for `module` and `moduleResolution`, reads from ./src and writes to ./dist. It enables `strict`, which the guide lists as a best practice, along with seven other flags.

```json
{
  "compilerOptions": {
    "target": "ES2022",
    "module": "Node16",
    "moduleResolution": "Node16",
    "lib": ["ES2022"],
    "outDir": "./dist",
    "rootDir": "./src",
    "strict": true,
    "esModuleInterop": true,
    "skipLibCheck": true,
    "forceConsistentCasingInFileNames": true,
    "declaration": true,
    "declarationMap": true,
    "sourceMap": true,
    "allowSyntheticDefaultImports": true
  },
  "include": ["src/**/*"],
  "exclude": ["node_modules", "dist"]
}
```